**Q: I know compaction on Claude Opus 5.6 needs a bigger `max_tokens`. Which requests get it? And I figure the Claude API errors out if my limit is too low?**

Don't count on an error. Placement depends on how you use compaction, which is in beta:

- **On demand:** put the larger limit on the request that asks for the summary, and handle the case where the summary is missing.
- **At a token threshold:** put it on every request that turns compaction on. A lower limit can leave the summary cut off or missing with no error.

For Claude Opus 5.6 the limit should be at least 16,000, or at least 64,000 with a streamed response at `xhigh` or `max` effort.